**Q: Will Claude's SDK refusal middleware reject a backup model that isn't one of the officially permitted fallback models?**

A: The list accepts it. The client-side refusal fallback middleware (beta) lets its fallback list name any model, and the list has no length limit.

The difference shows up in cost. A model outside the permitted fallback models answers at its normal price, with no credit applied. You're therefore free to append extra models as a last resort, however many you want, as long as you budget for those answers at the regular rate. If the credit matters to you, check each model in your list against the permitted fallback models before deploying.